**Q: Any real numbers comparing prompt cache settings on Claude Fable 5.1?**

Anthropic ran a 20-issue triage job at Claude Fable 5.1's launch prices under three settings. "Keep-alive" means the 5-minute cache refreshed by a `max_tokens: 0` request on the unchanged prefix every 4 minutes. Mean cost per session in USD, from August 26, 2026:

| Pause schedule | 5-minute cache | 1-hour cache | Keep-alive |
| --- | --- | --- | --- |
| No pauses | $2.42 | $3.09 | $2.29 |
| 10% of turns paused | $4.50 | $2.96 | $2.36 |
| Every turn paused 6 minutes | $22.89 | $3.01 | $2.62 |

Keep-alive cost the least on all three schedules. The plain 5-minute cache became far more expensive than the other two once every turn followed a 6-minute pause.